A confident wrong number on an invoice is worse than a blank, because nobody checks a figure that looks fine, and the extracted total carries into the coded entry, the payment run and the cash forecast. On that reasoning, Claude is told to mark an illegible total as unreadable, state which fields are clear (vendor, date and purchase order, for example), and ask the owner for the amount or a better photo. This instruction belongs to the ap-processor skill in Anthropic's Small Business plugin.